An astronomy club volunteer wants the club's chat helper to check the internet for current sky events. Copying the pattern of a custom tool he once wrote, he starts drafting a description and an `input_schema` for a homemade lookup function, then stalls on how to fetch the pages.

Claude Platform's web search tool is declared far more briefly. Anthropic's streaming example, which uses the Python SDK with Claude Opus 5.6 (`claude-opus-5-6`), defines it with three fields:

```python
tools = [{"type": "web_search_20250305", "name": "web_search", "max_uses": 5}]
```

Here `type` is `web_search_20250305`, `name` is `web_search`, and `max_uses` is 5. That definition has neither the `description` nor the `input_schema` found in a custom tool such as `get_weather`. The list is passed as the `tools` argument of `client.messages.stream(...)`, alongside `model`, `max_tokens` and `messages`.